**Telling the Claude API which deployment to unpause**

The choice of which Managed Agents deployment gets unpaused is made in the URL. A deployment, a configured instance of an agent, has a unique string identifier, and the caller places that string into the path of the beta Unpause Deployment endpoint. In a shell, the URL reads:

```
https://api.anthropic.com/v1/deployments/$DEPLOYMENT_ID/unpause
```

The slot filled by `$DEPLOYMENT_ID` is the path parameter called `deployment_id`, and the endpoint defines no other path parameter.